Releasing a package from anthropics/anthropic-sdk-typescript to package managers by hand needs two things: an organization or repository secret that has been set up, and the path of the package to publish, such as `packages/vertex-sdk` or `.`. The path is supplied when manually running a workflow in the Anthropic SDK for TypeScript repository, the GitHub action named `Create releases` (`create-releases.yml`).